**Must I create an API key just to try raw HTTP calls?**

*As far as I know, `ant auth login` only works for `ant` commands, so for hand-written HTTP requests to the Claude API I need a separate API key. Correct?*

No. The credentials from `ant auth login` also authenticate requests that you send with `curl` or any other HTTP client. Print the access token with `ant auth print-credentials --access-token` and send it as a bearer token in the `Authorization` header:

```bash
-H "Authorization: Bearer $(ant auth print-credentials --access-token)"
```

Keep the token out of `x-api-key`, which is only for API keys. One exception to plan for: when those same requests run in CI, authenticate with Workload Identity Federation instead of your `ant` login.